A coding assistant trims old messages as sessions grow. Its developer built a report of lost reasoning that removes duplicates by each item's position in the request, and the count rises after every trim.

The assistant uses Claude Fable 5.2, where preserved thinking ties each `thinking` block to the conversation before it. In `drop_block` mode, the Claude API drops blocks that fail this check and reports each in `input_transformations` with a `path`.

That `path` is a location, and locations shift when history is truncated or compacted. The same block then gets counted again at its new index. To identify a block reliably, the developer resolves each entry's `path` to the block in the request body that was sent. A `thinking` block is keyed by its `signature`, and a `redacted_thinking` block by its `data`.